The initiating-coverage skill in Anthropic's anthropics/financial-services repository lays out its final equity research report in six parts. Page 1 is the Investment Summary, in INITIATING COVERAGE format. Pages 2-5 cover the investment thesis and risks, and pages 6-17 hold Company 101. Financial analysis and projections take pages 18-30, valuation analysis takes pages 31-40, and appendices fill pages 41-50. This structure applies to the DOCX that Task 5, Report Assembly, produces.